**Q: We'd like ZDR on a model before the later date Anthropic assigned us for it. Allowed, or do we wait?**

A: You can start earlier. For a Claude Platform vendor whose end customers apply to Anthropic for zero data retention (ZDR), a later date on a specific model is the deadline for separating that model's traffic between the ZDR workspace and the 30-day-retention workspace. To use the model with ZDR ahead of that date, have an admin accept the Platform Zero Data Retention terms. Check your other models before doing so. If you also call other models that the terms cover, their traffic must already be separated when you accept, since acceptance turns on ZDR access for covered models in every workspace without 30-day retention.